Developers who see `Cloud gateway session expired` in Claude Code each time `session.ttl_hours` elapses may have sessions that the Claude apps gateway can't renew. In one such failure, the identity provider takes the refresh token yet sends back no id_token, then refuses the refreshed access token when the gateway queries its userinfo endpoint for claims. Claude Code receives `temporarily_unavailable` and holds on to the refresh token. The gateway logs `refresh failed request_id=<id>: invalid_token (…)`, and from v2.1.260 onward that line also carries the detail `(at userinfo_no_id_token, …)`.